Allowing Claude to say "I don't know" is a prompting technique in which the prompt explicitly grants Claude permission to admit uncertainty. It can drastically reduce false information in responses. A prompt asking Claude to act as an M&A advisor and analyze a report on a potential acquisition can end with this instruction:

```text
Focus on financial projections, integration risks, and regulatory hurdles. If you're unsure about any aspect or if the report lacks necessary information, say "I don't have enough information to confidently assess this."
```